**I figured the EFS Terraform file stores its state remotely, maybe in the new bucket. So archiving just the `.tf` file is enough?**

It isn't. The Terraform file for Enterprise Frontier Safeguards (EFS, in beta) customer-owned storage on Amazon S3 has no backend block, which means Terraform writes its state into the folder you applied from. Preserve that folder in full, including:

- `terraform.tfstate`
- `.terraform/`
- `.terraform.lock.hcl`

With the state gone, your next apply fails when it reaches the bucket, and it keeps failing until you fix the gap. There are two ways to do that: restore the state from a copy, or run `terraform import` for the resources so that Terraform tracks them again.